**Does an expired file in Claude's Files API still count against storage? And is "expired" the same thing as permanently erased?**

It stops counting, but expired and erased are different things. After a file passes its `expires_at` timestamp, its content is no longer retrievable through the API and is released from your storage quota. The underlying content, however, may be retained for a limited period afterward for safety review before permanent deletion, and the file's metadata remains visible for up to 30 days.

Anthropic describes expiration as a lifecycle feature, not a guaranteed-deletion control, so don't treat `expires_at` as the instant the content ceases to exist. If you finish with a file ahead of schedule, remove it before its expiration with `DELETE /v1/files/{file_id}`.